**Q: I always thought Haiku was too weak for agent tasks. Is there any evidence that Claude Haiku 5.5 can hold up?**

There is a measurement. On a Claude Managed Agents task set of 79 tasks, Claude Haiku 5.5 at `medium` effort passed 93% of attempts, at roughly $0.011 USD per passed attempt. That figure comes from a single run, so confirm it on your own tasks before relying on it.

Haiku 5.5 fits best where the work is high-volume or latency-sensitive and the outputs are checkable, meaning you can tell whether a result is right. If your agent's workload matches that description, Haiku 5.5 belongs among your candidates, priced on cost per completed task like the others.